**What does the circuit breaker in Inference hooks do, and will someone have to reset it by hand?**

The circuit breaker trips when there are sustained failures attributable to your AI security server, the HTTPS service that returns allow or deny verdicts for your Claude Enterprise organization. Once it has tripped, Anthropic stops contacting your server and applies your failure handling setting to every request. That setting is your organization's choice between blocking requests and allowing them to proceed without inspection, so while the breaker is tripped, all requests get whichever outcome you picked.

As for recovery, the breaker can reset automatically when your server returns verdicts again.